**Picking a number for a slow patent-summary job**

Prior-art reports at a patent search firm sometimes run well past half an hour on `claude-opus-5-5`, served through Claude Models on Google Cloud (Anthropic managed). The developer wants each long run to stop at a point that can be continued.

With Resumable Messages (beta, header `resumption-2026-10-08`), a paused turn can carry a resumption token that a follow-up request uses to carry on. On this platform a request can end after 30 minutes without one. Choosing a server timeout from 15 to 29 minutes lets the turn pause before that happens. The field goes at the top level of the request body:

```json
"server_timeout_minutes": 25
```

Reaching the timeout produces a 200 response with `stop_reason: "server_timeout"`, sometimes earlier than the value. If the response has a token, resume it the way a `max_tokens` stop is resumed. Some stops have no token.